**Learning that Claude Code ignored a malformed plugin field**

A plugin author whose `plugin.json` contains a badly formed `homepage` or `author` value can find out that Claude Code ignored the field, because a note says so. The note is visible in two places, the output of `claude plugin list` and the `/plugin` screen. It was among the additions in Claude Code 2.1.326 (November 16, 2026).